**Checking whether the prompt cache is warm from a mod**

Three questions about the prompt cache can be answered inside a Claude Code mod (extension code in a plugin): is the cache warm, when does it expire, and what caused its most recent miss. The answers come from `$.session.usage()` or from `session.measure`, under the name `promptCache`. Version 2.1.333 made this available on November 30, 2026.